**Q: In TypeScript, a streamed Claude refusal got through despite my fallback list. How can I tell why? And does PHP have the same hook?**

**A:** Set `onError` on `betaRefusalFallbackMiddleware()`, the TypeScript SDK's client-side refusal fallback middleware (beta). It's called when a streamed refusal reaches your code, and its `kind` takes one of three values: `no_credit_token`, `chain_exhausted`, or `request_failed`. If you don't set it, the default behavior logs the error, so check your logs for the case you already hit.

PHP has a different hook. `RefusalFallbackMiddleware` accepts `onFallback`, which has no default and runs before each retry. It receives the refused message, the fallback entry, and that entry's index. `onError` is only a TypeScript option, and `onFallback` is only a PHP option.